Owners of a home media server want to say "find what's filling my disk" and have Claude investigate. The app's author sees that the Claude API has two ways to run commands and can't tell which one reaches the owner's machine.

What separates them is who runs the code. The bash tool is client-side: Claude emits shell commands, and the harness (the developer's program that handles tool calls) executes them. Code execution is server-side: the code runs in an Anthropic-hosted container, with no client-side execution at all.

Because the disk in question sits in someone's living room, bash is the match here, with the app's harness executing each command on that server. Code execution would suit a different job, where Claude needs a sandbox that the developer doesn't want to manage.